Retiring a workspace or a Claude Managed Agents agent on Claude Platform on AWS is done with a `POST` to an `/archive` path below the resource ID, and each such route has a dedicated AWS IAM action. For an agent, the call is `POST /v1/agents/{id}/archive`; CloudTrail counts it as a Data event, and the permission is `ArchiveAgent`. For a workspace, the call is `POST /v1/organizations/workspaces/{id}/archive`; this one is a CloudTrail Management event, permitted by `ArchiveWorkspace`.